Prompt chaining, the technique of splitting a complex task into sequential steps with separate prompts, trades latency for higher accuracy. That is the assessment in Anthropic's article "Best practices for prompt engineering for 2026", dated November 10, 2025. Latency increases because a chain needs multiple API calls. In return, the article says, chaining often dramatically improves accuracy and reliability for complex tasks, because each individual task in the chain is easier.